Owen became a team lead last month and must tell an employee that her performance has slipped. His company offers an AI rehearsal tool, and he asks what happens once he presses start.

In Yoodli, a roleplay platform built on Claude, a session begins by loading three things that the organization has defined: the scenario, the persona and the evaluation framework. The persona is the character the AI plays. Anthropic's case study lists a skeptical buyer, a frustrated customer, or a direct report in a difficult performance conversation, which is the one Owen needs.

During the roleplay the system does three jobs. It converts his speech to text, generates the persona's next response in real time, and tracks signals like pacing, filler words and conversational structure.